The jurisdiction footprint is the set of answers that the ip-legal plugin's cold-start interview (in anthropics/claude-for-legal) collects about where a user holds registrations and where they enforce. Three of the plugin's skills draw on it: /clearance, /fto and /portfolio. The interview gives the user two reasons. Every trademark clearance check and every freedom-to-operate (FTO) triage needs to know which jurisdictions matter, and the portfolio register tracks renewals in each of those jurisdictions.